A finance-minded infrastructure lead has reserved Amazon Bedrock capacity and wants it fully used before any traffic spills elsewhere. The Claude apps gateway arranges this through upstream order plus a model map in `gateway.yaml`.

She lists the provisioned-throughput upstream first, for example `bedrock-pt` in `us-east-1`. After it come on-demand `bedrock-od` in `us-west-2`, a second account as `bedrock-acct2`, and `anthropic-fallback` last. Under `models:`, only the first name maps to the provisioned-throughput ARN:

```yaml
models:
  - id: claude-opus-4-8
    label: Claude Opus 4.8
    upstream_model:
      bedrock-pt: arn:aws:bedrock:us-east-1:111111111111:provisioned-model/abcdef
      bedrock-od: us.anthropic.claude-opus-4-8
      bedrock-acct2: us.anthropic.claude-opus-4-8
      anthropic-fallback: claude-opus-4-8
```

The other Bedrock upstreams keep the on-demand ID, so provisioned capacity is exhausted before failover. A request that lands on the direct Anthropic API falls under a different agreement, geography, and other terms.